# Federated sign-in: how an AWS identity becomes a Claude Console session

Federation lets one system vouch for a user's identity to another. Claude Platform on AWS, the Anthropic-operated Claude API platform reached through an AWS account, uses it for the Claude Console: AWS IAM decides who may enter, and the Claude Console accepts that decision.

The sequence begins with a permission. The person assumes an IAM role that holds `aws-external-anthropic:AssumeConsole`. On the **Claude Platform on AWS** service page in the AWS Console, they select **Admin** or **Developer** and click **Sign in**. The AWS Console then issues a JWT (JSON Web Token) and redirects the browser to `platform.claude.com`.

No Claude Console user has to exist beforehand. At the first sign-in, the platform provisions one just-in-time, meaning at the moment it is first needed. The resulting session is scoped to the Claude Platform on AWS organization, and the bottom-left of the sidebar shows **Account managed by AWS**.

This arrangement explains where membership is managed. Adding or removing people from the organization is done in AWS IAM, not in the Claude Console. API keys also come from the AWS side, since they are generated in the AWS Console.

The Claude Console still has its own jobs. Spend limits are set there, and requests for higher rate limits are made there. The charges themselves flow through AWS Marketplace, where usage is billed in Claude Consumption Units and does not draw on prepaid credits. Someone who needs to set a spend limit therefore needs the IAM role first, because the federated sign-in is the route to the Claude Console.